**Q: Checking my understanding of the equity-research plugin in Claude for Financial Services: `/earnings` is for after the print and there's a separate command for before it?**

Correct. In the equity-research plugin of Anthropic's Claude for Financial Services repository, `/earnings` triggers the earnings-analysis skill, which writes post-earnings quarterly update reports. The pre-earnings counterpart is `/earnings-preview`, which triggers earnings-preview for scenario analysis and key metrics.

Two related skills in the same plugin support coverage work. Running `/model-update` invokes model-update, which updates financial models with new data. Running `/initiate` invokes initiating-coverage, which the repository describes as producing institutional-quality initiation reports.